A team that shares a development machine can have it appear as a ready-made SSH connection in Claude Desktop for everyone who signs in with a Claude account. The admin describes the connection with an `id`, a `name` and an `sshHost`, and deploys it in managed settings under `sshConfigs`:

```json
{"sshConfigs": [{"id": "shared-dev-vm", "name": "Shared Dev VM", "sshHost": "dev.example.com"}]}
```

People remain free to define further connections under the same key in their `~/.claude/settings.json` file. Confining Desktop to approved hosts is done separately, with `sshHostAllowlist`.